**The production work orders setting in Claude for Manufacturing**

Claude for Manufacturing records the origin of production work orders as either **ERP** or **MES only**. ERP applies when the `workorder` record type is present and returns this plant's work orders. MES only applies when the ERP holds none, as at plants that run production in the MES (manufacturing execution system). Under MES only, the `data-consolidate` skill takes work order identity from the MES export. It then reports *"work orders: MES only, per the plant profile"*, never hundreds of mismatches.